A developer at a property management firm has built an assistant on the Claude API that answers tenants' questions about a long lease handbook. Every question sends the whole handbook again, and she dislikes waiting and paying for Claude to work through the same pages each time.

Prompt caching fits this case. It stores the computational work that Claude does on a request's messages so that follow-up requests can reuse it. Her first request writes that work to the cache, and later requests read from the cache instead of reprocessing the handbook, which makes them faster and cheaper. She marks the handbook's block with a cache breakpoint, the field `cache_control` set to `{"type": "ephemeral"}`. The benefit appears only when identical content is sent repeatedly, within the cache's default lifetime of 5 minutes. A handbook sent once gains nothing.